Watching for unfamiliar certificate authorities (CAs) on a Claude Enterprise MCP tunnel is up to the organization, because Anthropic doesn't email anyone when a tunnel's CAs change. A newly added CA is recorded on the tunnel's page under **Organization settings > Tunnels** (https://claude.ai/admin-settings/tunnels). It is also recorded in the Compliance API, provided that API is turned on. Each of these records is delivered to the organization through Anthropic's content delivery network (CDN).